Before allowing anything to run at night with nobody watching, an ERP owner asks one thing: could it alter a work order while the office is dark?

For the `daily-production-report` skill in Claude for Manufacturing, the stated answer is no. The skill is read-only. It reads, computes, prices and proposes, and it writes nothing to any system of record. When connected, it reads the ERP (Oracle NetSuite or Infor M3) for standard cost and open work orders, and a maintenance-system connector (Limble is the worked example) for maintenance work orders in progress.

The skill gives this read-only design as precisely the reason that Chain 3, the plugin's overnight batch that produces the report before the morning meeting, is safe to run unattended. The plugin is a reference implementation, provided AS IS and without warranty.